A backend developer named Tobias rewrote one of his team's skills last week. Some runs now look better and some look worse, and he can't tell whether the rewrite helped or whether he is seeing ordinary spread between runs.

His question falls within what the skill-creator plugin is for. Its README, in Anthropic's GitHub repository anthropics/claude-plugins-official, names four occasions for using it: when users want to create a skill from scratch, update or optimize an existing skill, run evals to test a skill, or benchmark skill performance with variance analysis.

The last two apply to Tobias directly. Evals, short for evaluations, are tests of the skill, and variance analysis looks at how much results vary. If he decides on another revision afterward, updating or optimizing an existing skill is on the same list, as is building a new one from scratch.